While testing a blog-proofreading tool, a developer points Claude at a post on their own site and later spots the visit in the web server's access log. Having read that the tool is eligible for Zero Data Retention (ZDR), they wonder how the two things fit together.

The web fetch tool on Claude Platform is ZDR eligible, with restrictions for Covered Models. Versions from `web_fetch_20260209` onward are also not eligible for Legacy ZDR or EFS ZDR by default, since they use dynamic filtering, the step where Claude runs code to trim fetched content.

That eligibility does not govern the site being read. Website publishers might retain request data, such as fetched URLs and request metadata, according to their own policies, and in this test the developer is the publisher. The fetched web content itself is returned in the API response.